**spiffe-helper**

spiffe-helper is a sidecar utility for SPIFFE workloads. It connects to the SPIRE Agent socket and fetches a JWT-SVID, a signed JWT holding the workload's identity, for a given audience. It writes the token to a file and fetches it again before expiry. Daemon mode is its default. For Workload Identity Federation with the Claude API, the audience to request is always `https://api.anthropic.com`.